In the Claude for Manufacturing plugin, the `onboarding` skill has two rules about the plant's own documents. When a document contradicts what the user says, the user's answer wins, and Claude names the contradiction once, together with the file, so that a stale document gets found. When the plant has no documents to hand, Claude skips Step 2, the bulk document drop, and asks the questions of every later step directly.